A data analyst joins the plant's ERP and MES (shop-floor production) data and finds the ERP holds parts for several businesses. In Claude for Manufacturing, if the ERP scope for plant parts and locations is unset, `data-consolidate` and every other ERP reader report "scope not set" as a gap, pull nothing whose scope they would have to guess, and offer the item prefix they saw as a question.

Two other scope settings have their own fallbacks. With the part revision location unset, the revision check in `supplier-quote-request` and `quote-build` says where it looked and that the location is not set, and its hard stop holds. With no work order source set, `data-consolidate` treats the ERP as the source; if the ERP returns none, it says so once rather than reporting every MES row unmatched.